**Q: I'm adding a small utility to the Anthropic SDK for TypeScript. Since `src/lib/` is for hand-written code, I assume anything I put there stays private. Correct?**

No. In `@anthropic-ai/sdk`, everything in `src/lib/` is public, with one exception: `src/lib/internal/`, which the package's `exports` map blocks the same way it blocks `src/internal/`. A module dropped straight into `src/lib/` becomes something users can import.

The repository's CLAUDE.md gives each kind of code a home. Plumbing that only the SDK uses goes in `src/internal/`. Shared primitives, with `sleep` as the named example, are in `src/internal/utils/`. A type that is part of the public API goes in `src/core/`. If your utility is SDK-only plumbing, put it in `src/internal/`.